`initial_events` is the parameter of `client.beta.sessions.create` in the Python SDK that lets a Claude Managed Agents session receive its first message in the request that creates it:

```python
import os

from anthropic import Anthropic

client = Anthropic()

session = client.beta.sessions.create(
    agent=os.environ["AGENT_ID"],
    environment_id=os.environ["ENVIRONMENT_ID"],
    initial_events=[
        {
            "type": "user.message",
            "content": [
                {"type": "text", "text": "List the files in the working directory."}
            ],
        },
    ],
)
print(session.id)
```

The call also takes the agent's ID as `agent` and the environment's ID as `environment_id`. The agent begins working immediately, and the printed session ID begins with `sesn_`.